**With the Zoom Meeting SDK on Unreal, I suspect my docs and my wrapper package being from different releases could matter. Is that worth checking?**

It is. The "Unreal Common Issues" guide in the partner-built Zoom plugin, part of Anthropic's knowledge-work-plugins repository, lists exactly that under version mismatch issues: verify that the wrapper package version and the docs come from the same release family. The wrapper package is the one that exposes the SDK to Unreal. The guide pairs this with another check, which is to confirm that your Unreal engine version is compatible with the package. That makes two comparisons: engine version against package, and package version against documentation.